Kenji is a machine learning engineer with a training script that needs GPUs. His company runs on Databricks, and he wants to send the job to serverless compute from the command line and manage it there.

The Databricks plugin for Claude includes a skill for this, called `databricks-ai-runtime`. It covers Databricks AI Runtime, meaning the `databricks air` CLI commands. Those commands submit and manage GPU training workloads on Databricks serverless compute. The skill's description lists writing and submitting `databricks air` workloads among its uses.

That matches Kenji's case on each point: the workload is training, the hardware is GPU, and the target is serverless compute. He gets the skill by adding the Databricks plugin from the Claude plugin marketplace, where `databricks-ai-runtime` appears among the included skills.